A group controller is combining the accounts of a parent company and its two subsidiaries. Amounts the companies owe each other must disappear from the combined statements, yet a leftover balance keeps appearing.

According to the reconciliation skill in Anthropic's finance plugin, found in anthropics/knowledge-work-plugins, an intercompany reconciliation reconciles balances between related entities to ensure they net to zero on consolidation. The skill's process has five steps. The controller pulls intercompany receivable and payable balances for each entity pair. She compares Entity A's receivable from Entity B to Entity B's payable to Entity A. She identifies and resolves differences, then confirms that all intercompany transactions have been recorded on both sides. Last, she verifies that the elimination entries are correct for consolidation. With three companies, she repeats the comparison for each pair until the source of the leftover balance is found.